`anthropic.Anthropic` creates the client through which Python code calls the Claude API. The Claude Cookbook guide "Summarization with Claude" (August 7, 2024) builds it from an API key, with the placeholder string replaced by the real key:

```python
import anthropic

api_key = "ANTHROPIC_API_KEY"  # Replace ANTHROPIC_API_KEY with your actual API key
client = anthropic.Anthropic(api_key=api_key)
```

Writing the key directly in the code is one of two options. The alternative keeps the key private by storing it in a `.env` file and loading it with `from dotenv import load_dotenv` followed by `load_dotenv()`.